**Scripts in several languages within one Claude Code plugin**

Scripts written in more than one language may need different runtimes and bring dependencies specific to each language. For a Claude Code plugin in that position, the plugin-structure skill (plugin-dev plugin, anthropics/claude-plugins-official) suggests one folder per language inside `scripts/`, for example `scripts/bash/`, `scripts/python/` and `scripts/javascript/`. Its component-patterns reference lists this layout as language-based organization.